Keisha has just installed a documentation plugin and is about to ask for help with authentication in her app. She looks for a menu or command to switch it on and finds none, so she asks how to make it apply to her request.

With the Context7 plugin from the Claude marketplace, she adds the words "use context7" to any prompt where she needs current documentation. The marketplace listing gives two examples:

```
Create a Next.js middleware that checks for a valid JWT in cookies. use context7
```

```
Configure a Cloudflare Worker script to cache JSON API responses. use context7
```

In each case the phrase comes after the ordinary request. Context7 is an MCP server from Upstash that pulls version-specific documentation and code examples from source repositories, so the phrase brings that current material into her prompt.